**Back-to-back compactions with no model output**

Context compaction (summarization) in a Claude Managed Agents session can happen several times consecutively, but only up to a maximum if the model emits no message and no tool call in between. At that maximum the turn stops. The cause is the run of compactions, not a request failure. Clients reading the beta endpoint `GET /v1/sessions/{session_id}/events` on the Claude API see a `session.error` event whose `error.type` is `compaction_limit_reached_error`.